**Q: Claude connector listing: any auth type with any URL option?**

Not quite. You pick the URL option and the authentication type separately for a remote MCP server listing, but the URL option rules out some types:

| Type | Universal URL | Multiple URLs | URL pattern |
| - | - | - | - |
| `oauth_dcr` (Dynamic Client Registration) | Yes | Yes | Yes |
| `oauth_cimd` (Client ID Metadata Document) | Yes | Yes | Yes |
| `oauth_anthropic_creds` (Anthropic-held client credentials) | Yes | Yes | No |
| `custom_connection` (URL or client credentials entered at connection time) | Yes | No | Yes |
| `none` (no authentication) | Yes | Yes | Yes |

Two pairings fail: Anthropic-held credentials with a URL pattern, and `custom_connection` with Multiple URLs. Using `custom_connection` also means contacting `mcp-review@anthropic.com`.